PHP developers have two ways to tell Claude Platform on AWS, the Anthropic-run route to Claude via AWS, which region and workspace to use. One passes them in code as named arguments written in camelCase (`awsRegion:`, `workspaceId:`). The other exports `AWS_REGION` and `ANTHROPIC_AWS_WORKSPACE_ID` and leaves the parentheses empty. Either form constructs the same class, `Anthropic\Aws\Client`, which needs two Composer packages.

```bash
composer require anthropic-ai/sdk aws/aws-sdk-php
```

```php
$client = new Anthropic\Aws\Client();
```